# Side by side: two usage logs from Claude API chat loops

Both logs below come from multi-turn conversations with prompt caching enabled, and the numbers are illustrative. Each request carries a breakpoint, the `cache_control` marker that ends the cached prefix, on its newest turn.

**Log A**

| Turn | `cache_read_input_tokens` | `cache_creation_input_tokens` | `input_tokens` |
|---|---|---|---|
| 7 | 52,000 | 1,400 | 20 |
| 8 | 53,400 | 900 | 20 |
| 9 | 54,300 | 1,100 | 20 |

Log A is what a steady loop should produce. Reads cover the whole earlier prefix and climb with each turn. Writes stay small because the API bills a write only for the part beyond the highest cache hit, which is roughly the last assistant reply plus the new input. The uncached field holds just the tail after the final breakpoint.

**Log B**

| Turn | `cache_read_input_tokens` | `cache_creation_input_tokens` | `input_tokens` |
|---|---|---|---|
| 7 | 0 | 53,400 | 20 |
| 8 | 0 | 54,300 | 20 |
| 9 | 0 | 55,400 | 20 |

In Log B, nearly the entire conversation is written again on every call. Three explanations fit this pattern:

1. Something changes the prefix upstream of the breakpoint.
2. Thinking is enabled on a model that strips thinking blocks from prior turns.
3. One turn appends more than 20 positions, where a run of parallel tool calls counts as a single position.

The table alone cannot pinpoint a changed byte. A read can land only where some earlier request wrote a breakpoint, so a broken prefix shows up as reads collapsing, often to zero. Causes 2 and 3 are ruled out from the model and the turn shape. For cause 1, a diff of consecutive request payloads, or cache diagnostics on platforms that offer it, finds the exact spot.